Film festival submissions arrive as free-form emails, and each must be filed as a short, a feature or a documentary through one of three functions. The developer wrapped the Claude request in a retry loop that catches two failures: a reply with no function call, and a call whose fields don't fit.

Two settings on the Claude Messages API cover those cases together. A `tool_choice` of `{"type": "any"}` forces Claude to call one of the tools, which it picks. Strict tool use, turned on with `strict: true` on the tool definitions, is the other half. Combined, they guarantee both a tool call and inputs that match the schema.

The model must accept forced tool use, as Claude Opus 5 does without manual extended thinking. Claude Opus 5.6 and 5.5, Sonnet 5.6 and 5.5, Fable 5.2 and 5.1, and Mythos 5.2 and 5.1 answer `any` with a 400 error.